**Bedrock guardrail keeps tripping on requests through our Claude apps gateway. How do I tell which filter did it?**

Use `guardrail_trace` on the Bedrock upstream. It arrived with Claude Code 2.1.314 on October 30, 2026, as an addition to Claude apps gateway upstreams that point at Amazon Bedrock. Its job is to log which Amazon Bedrock guardrail filter fired on a given request. The text that the filter matched is left out of that log, so you learn which filter reacted but not the words in the request that triggered it.